The Epiq Discover listing in the Claude marketplace names seven tools for documents, analysis and reports on the Epiq Discover eDiscovery platform:

```
get_document
get_document_history
download_document
analyze_domains
assess_data
export_data_assessment
generate_report
```

They sit within the listing's stated capabilities, which include document retrieval and history, email-domain analysis, Early Data Assessment and reports.